A choir administrator's helper, built on Claude Sonnet 5 with the computer use tool, gets stuck twice. The member list in the sheet-music lending program will not move, and the attendance spreadsheet needs individual cells selected.

Each problem has a workaround. The scroll action supports four directions (up, down, left, right) and a specified amount, but in some applications it does not take effect. Keyboard alternatives such as Page Down can help there, so the prompt can tell Claude to press that key when the list stays put.

For the spreadsheet, the fine-grained mouse actions `left_mouse_down` and `left_mouse_up`, along with modifier-key combinations, select individual cells. Complex spreadsheet operations might still need multiple attempts, so the developer should allow for retries and check the finished sheet.